# How to look up a name from the ID on a Compliance API activity

An activity in Claude's Compliance API carries an ID, and finding the name that belongs to that ID takes a specific credential. Anthropic's Claude changelog gives the rule in one sentence: "To look up a name from the ID on an activity, use a Compliance Access Key with the read:compliance_user_data scope."

Two terms appear in that instruction. The Compliance Access Key is the credential used for the lookup. A scope is a named permission that a key holds, and the one needed here is:

```
read:compliance_user_data
```

The lookup comes down to three steps:

1. Take the ID from the activity in question.
2. Confirm that the Compliance Access Key to be used has the `read:compliance_user_data` scope.
3. Use that key to look up the name from the ID.

## Where this instruction comes from

The guidance was published as part of the announcement that Compliance API transcripts of Microsoft 365 sessions had become generally available. In that release, the API's local session endpoints reached general availability for Claude for Microsoft 365, covering sessions held in Word, Excel, Outlook, and PowerPoint.

The changelog files that announcement under the Claude product and the Enterprise account type. It tags two departments, Legal and Security.